**Q: I built a Claude Cowork project from a folder on my laptop, and now it shows up in my Claude account. Did the whole folder get uploaded? It has several gigabytes of video in it.**

No, your video wasn't uploaded. A Claude Cowork project that you created from a folder on your computer moves to your Claude account automatically, which is why you see it there without having done anything. The files themselves aren't part of that move.

For Claude to read or write those local files from a session in the cloud, Claude Desktop has to be open on your computer and the folder has to be one you've connected.